**Questions and answers: Claude's defensive use cases and the tools behind them**

The answers report what Anthropic states on its cybersecurity solutions page.

**Does Claude work only with its own findings?**
No. In the triage use case, available in Claude Security and as the open-source Triage skill, Claude accepts raw findings from any scanner. It confirms exploitability by reading the surrounding code, merges duplicates by root cause, and orders the rest by precondition and impact so that engineers reach real issues first.

**How does Claude's detection differ from static tools?**
Anthropic says Claude reasons about reachability and exploitability the way a researcher does, catching vulnerabilities that static tools often miss. Every finding is then re-verified in a separate triage pass to help cut false positives. Detection comes in Claude Security and as the open-source Vulnerability detection agent.

**What helps an analyst holding only raw indicators?**
The threat-context use case does. Claude builds a threat model from the codebase and past vulnerabilities, then adds infrastructure links, attribution and ATT&CK mapping to the indicators. Two open-source tools cover this work: the Threat Intel Enrichment agent and the Threat Model skill.

**Will automated review hold up a pull request?**
Anthropic says it will not. Through Security guidance in Claude Code and Code Review in Claude Code, Claude checks its edits while writing and fixes issues in that session. Specialized agents then re-examine pull requests against the codebase and post verified findings inline without blocking review gates.

**Can a team build its own security agent?**
Yes. The Claude Developer Platform supports defender tools and custom security agents via the Agent SDK, MCP and the Claude API, with sandboxed execution, credential isolation and audit logging built in.